An IT administrator at a beverage distributor has been asked to write a short summary of what a field sales integration would expose to Claude. She needs a count of its tools and the kinds of records they touch.

The Badger Maps (Standard) listing in the Claude marketplace names 21 tools. Sorted by the subject in their names, they fall into five groups:

- Accounts: 10 tools, such as `search_accounts` and `update_account`
- Routes: 4 tools, such as `create_route`
- Check-ins: 3 tools, such as `create_checkin`
- Follow-ups: 2 tools, such as `list_overdue_followups`
- Users: 2 tools, such as `find_user`

Her summary can say that Badger Maps (Standard) brings 21 tools covering accounts, check-ins, routes, follow-ups and users, with accounts as the largest group. The names begin with create, delete, find, get, list, search or update.